**Q: I've got Claude's code execution tool in my plans for turning sensor readings into plots. How does the data get in, and how do the plots get back to me?**

Pair the code execution tool with the Files API, which handles both directions. On the way in, upload your inputs, such as datasets and documents, through the Files API. Each upload gets a `file_id`, and a `container_upload` content block in the Messages request uses that ID to send the file to the code execution tool. On the way out, files that the tool creates, such as charts, can be downloaded through the Files API.

Only files created by the code execution tool or by skills are downloadable, so you can fetch the plots but not the readings that you uploaded.